**A starting model that yields to every other choice**

Sometimes you want Claude Code to open new sessions on a certain model only when nothing else has picked one. An organization default model, a `model` value in any settings file (a saved `/model` choice counts), `ANTHROPIC_MODEL` and `--model` should all still win. In Claude Code v2.1.236 or later, the environment variable with this behavior is `ANTHROPIC_DEFAULT_MODEL`, which takes a model alias or a model name.

```bash
ANTHROPIC_DEFAULT_MODEL=sonnet claude
```